`isDesktopExtensionEnabled` is a Claude Desktop device key, a setting that a device management tool installs on a computer. When an Enterprise organization uses **Block all desktop extensions** (beta, Claude Desktop 4.29.0 or later) and this key is already set on a computer, the key decides whether desktop extensions work there, even when its value is `true`. The extension directory is handled separately: it stays hidden unless the `isDesktopExtensionDirectoryEnabled` key is also set to `true` on that computer.